Before shutting down a finished project's workspace on Claude Platform, check what still depends on it, because there is no way back. Its Developer API keys are all archived within seconds, though they remain listed in the Admin API with an archived mark. Organization-scoped keys lose the ability to act there too. The workspace is deactivated while its historical data stays for reporting. The Claude Console command that does this is **Archive workspace**, in the **More actions** menu.